**If a Claude API response has a field that my version of the Ruby gem doesn't know about, can I still read it? And does pattern matching work on responses?**

You can read it with bracket syntax. Every parameter and response object in the Anthropic Ruby SDK inherits from `Anthropic::Internal::Type::BaseModel`, which exposes all fields, unknown ones included, through `obj[:prop]`.

Pattern matching works for known fields, in the form `obj => {prop: prop}`. For unknown fields, use the brackets.

```ruby
anthropic = Anthropic::Client.new
message = anthropic.messages.create(
  max_tokens: 1024,
  messages: [{role: "user", content: "Hello, Claude"}],
  model: :"claude-opus-5-6"
)

message => {content: content}             # known field
puts(message[:my_undocumented_property])  # placeholder for an unknown field
```